An insurance-quote chatbot is about to move to a cloud provider, and its developer depends on seeing each model run inside a request when she debugs. She wants to choose a way of reaching Claude that still gives her that server-side view.

That view comes from OpenTelemetry API tracing, in which the Claude API itself produces spans, the individual steps of a request's trace. Whether used alone or combined with SDK tracing, it is supported on three platforms:

- Claude API
- Claude Platform on AWS
- Claude Models on Google Cloud (Anthropic managed)

The names need careful reading. Amazon Bedrock, Claude Models on Google Cloud (Google managed), and Microsoft Foundry are not on this list, even though OpenTelemetry tracing as a whole is stable there. On a supported platform, an admin sets up API tracing in the Claude Console or with the Admin API.